On a freshly set up machine, an administrator named Ingrid launches the team's Ruby chatbot against a Node.js server, and it fails before any chat prompt appears. The program is the Ruby client from the Model Context Protocol (MCP) "Build an MCP client" tutorial, and the command and error look like this:

```bash
bundle exec ruby client.rb path/to/build/index.js
```

```
Failed to spawn server process
```

This message calls for ensuring that the command which runs the server is available: `ruby`, `python3` or `node`. The client supports Ruby, Python and Node.js servers and determines the type from the script's file extension. Because Ingrid's server is a `.js` file, `node` is the command to check. For a `.py` server it would be `python3`, and for an `.rb` server, `ruby`.